# Worked example: a Zoom App that adapts to the client it runs in

Some Zoom Apps SDK APIs are missing from some Zoom client versions. The migration guide in the zoom-apps-sdk skill of the partner-built Zoom plugin for Claude shows two runtime checks that deal with this.

**Check 1: inspect the result of `config()`.** The app passes the capabilities it wants and a `version` value.

```javascript
const config = await zoomSdk.config({
  capabilities: ['authorize', 'getMeetingContext', 'newFeature'],
  version: '0.16'
});

if (config.unsupportedApis.includes('newFeature')) {
  console.log('newFeature not available in this client version');
  // Graceful degradation
}
```

Here `'0.16'` is the SDK API version that the app expects, and it is not the NPM package version of `@zoom/appssdk`. Declaring it helps Zoom maintain backward compatibility, and the guide advises the latest supported value. On the returned object, `unsupportedApis` reveals requested capabilities that this client version lacks, so the app can degrade gracefully.

**Check 2: ask before calling.** `zoomSdk.getSupportedJsApis()` returns `supportedApis`, which the app tests with `includes` ahead of using an API. The following code uses that test to pick an OAuth flow.

```javascript
const { supportedApis } = await zoomSdk.getSupportedJsApis();

// Check before using an API
if (supportedApis.includes('authorize')) {
  // Safe to use In-Client OAuth
  await zoomSdk.authorize({...});
} else {
  // Fall back to web redirect OAuth
  window.location.href = '/install';
}
```

On a client that lists `'authorize'`, the first branch runs In-Client OAuth through `zoomSdk.authorize`, whose arguments are elided as `{...}`. On a client that does not, the second branch sends the user to `/install` for web redirect OAuth.